Anthropic Sandbox Runtime (srt) treats hard links differently from symbolic links, because a hard link is a second name for the file itself. On Linux, a file outside the allowed write paths can be written through a hard link that already exists inside one of those paths. A sandboxed command cannot create such a link. On macOS, nothing is promised for a file in that situation.